`anthropic-workspace-id` is the header that holds the end customer's Bedrock project ID when an Enterprise Frontier Safeguards (EFS) request on Amazon Bedrock uses the Messages API. The other two APIs place the same ID elsewhere:

| API | Project ID location |
| --- | --- |
| Messages | `anthropic-workspace-id` header |
| `InvokeModel` | `X-Amzn-Bedrock-ProjectIdentifier` header |
| `Converse` | `projectIdentifier` in the body |

Streaming versions follow the rule of their API. Code written with an AWS SDK supplies the ID as `projectIdentifier`. Placement matters, since a request that names no project can be served without EFS and without an error.